At https://platform.claude.com/docs/en/about-claude/model-deprecations, the Claude Platform page called "Model deprecations" records two things about each model: its lifecycle status and its retirement commitment. Coverage extends to every Claude model. Claude Fable 5 shows what such values look like, with a status of Active (legacy) and a retirement date that is not sooner than June 9, 2027.